Suppose a research agent built on the Claude API gives good answers, but its runs are slower and pricier than you want. You can address both with two changes to what the agent sees: state that time matters, and report the elapsed time with each request. Together they are the elapsed-time lever. Expect that some quality may be lost. With Claude Opus 5.5 at `medium` effort, Anthropic saw shorter, cheaper runs and a score a few points lower, so compare results with and without the changes on your own workload first.